Default effort is the effort level a Claude model runs at when a developer does not choose one, and it varies by model. Claude Sonnet 5.5 and Claude Fable 5.1 default to `high`. Claude Fable 5.2 defaults to `high` on the Messages API. Claude Opus 5.5 and Claude Haiku 5.5 default to `medium`. Effort is one of the Claude Platform's levers for trading cost against intelligence.